**Taking a tool away partway through a conversation**

A conversation on the Claude beta Messages API may reach a stage where a tool should stop being available to the model. The tool, or a whole MCP toolset, can be withdrawn at that spot, whether it was declared in the request's `tools` or defined in an earlier part of `messages`. The withdrawal holds from that position onward. It is expressed as a `tool_removal` block (`BetaRequestToolRemovalBlock`), whose `tool` field names the target.